**Q: What order do Claude Tag list results arrive in, and what page sizes are legal?**

Every list in the Claude Tag API (beta, for Claude Enterprise organizations) is sorted newest first by `created_at`, and no other ordering is offered. That field is `createdAt` in the Java and PHP SDKs and `CreatedAt` in C# and Go. If you need a different order, sort the results in your own code.

Page size comes from `limit`, spelled `Limit` in C# and Go. Leave it out and the page size is 20. Valid values run from 1 to 100, and anything outside that range, such as 0 or 101, returns `400` on every list instead of being adjusted to fit.